Very long conversations can exceed what the Claude Messages API is able to pinpoint when it compares consecutive requests for prompt cache changes. Take a lengthy history in which the model, system prompt and tools are all unchanged and a single message deep in the list was altered. The response might report `unavailable` instead of an exact divergence point. This limit of cache diagnostics, the feature enabled by the `diagnostics` request object, is called the comparison horizon.